**`too_many_report_groups` error**

`too_many_report_groups` is an error code of the Claude API's beta Organization API that comes with HTTP status 400. It means that a day in the report has usage in more groups than the report can return. The error message names the endpoint to use instead. Its details object carries the code:

```
details: BetaTooManyReportGroupsErrorDetails
  error_code: "too_many_report_groups"
```